An architecture firm zips its plugin directory for a trial check before connecting it. The first attempt adds a form field with the team name and gets `400`. The second includes large sample drawings and gets `413`.

In the Plugins API for Claude Enterprise organizations, `POST /v1/organizations/plugin_marketplaces/validate_archive` reports what a synchronization of the zipped marketplace would do. It returns `400` if the body is not `multipart/form-data`, if the `archive` part is absent, repeated or not sent as a file part with a file name, or if any other form field is present. The `413` means that the `archive` part, or the request's declared body length, exceeds 32 MB. The firm can trim the archive, or validate by URL with `validate_repository` if the repository is public on GitHub. The Python SDK call sends only the archive:

```python
client = anthropic.Anthropic()

with open("marketplace.zip", "rb") as archive:
    report = client.organization.plugin_marketplaces.validate_archive(archive=archive)
```